The variance-commentary skill in Anthropic's anthropics/financial-services repository delivers two things. The first is the commentary table, which lists each flagged P&L or balance-sheet line with its values, its variances and a one-sentence driver explaining the movement. The second is a short narrative, 3–5 sentences long, that summarizes the biggest movers of the period.